Anthropic's current Claude models are Claude Fable 5.2, Claude Opus 5.6, Claude Sonnet 5.6 and Claude Haiku 5.5. The company names six areas in which these models excel:

1. Reasoning
2. Coding
3. Multilingual tasks
4. Long-context handling
5. Honesty
6. Image processing

For guidance on prompting them, both general and model-specific, developers can turn to the Prompting best practices guide.